**Mode switches built from mid-conversation system messages**

A mode switch is one use of the mid-conversation system message, the `role: "system"` entry that the Claude Messages API accepts inside `messages` on models such as `claude-opus-5-6`. When a session-level mode is turned on, the message grants standing consent to an expensive capability, for instance launching multiagent workflows automatically. The pattern has two further parts. A short refresher is sent every several turns while the mode lasts, and an exit notice is sent once the mode is turned off.